**Q: We run Claude for M365 through our own gateway with no Claude accounts, and we're changing the gateway URL. What happens to people's chats?**

They stop appearing until the earlier connection is used again. In a third-party platform deployment without a Claude account sign-in, chat history must match the connection as well as the user, organization, and Office app. The connection means the gateway URL, Foundry resource, Google Cloud project, or AWS account.

The hidden conversations are not safe indefinitely. They still count toward the 50 that each Office app keeps, so the oldest are deleted as new conversations are saved. Also, if users sign out in order to change the connection, that sign-out deletes their Outlook conversations.